A query containing "x-zm-signature", "webhook", "event subscription" or "crc" sets the `webhooks` flag in the Zoom plugin's example `zoom-general` router (knowledge-work-plugins repository). Likewise "oauth", "pkce", "authorization code", "account_credentials" or "token refresh" sets `oauth`, and phrases such as "zoom mcp", "mcp server", "tools/list", "tools/call" or "semantic meeting search" set `mcp`. There are 19 such boolean signals, all found by substring matching on the lowercased query through the `hasAny` helper. The function that computes them is `detectSignals`.

```ts
export function detectSignals(rawQuery: string): Signals {
  const q = rawQuery.toLowerCase();
```